**Q: Odd one: I'm running Claude browser use on a Mac, and my screenshot files come out twice the size of my screen coordinates. Did I break something?**

Probably not, since Anthropic lists this as a common issue for browser use on macOS. Its May 2026 guide, "Best practices for computer and browser use with Claude", warns that macOS screenshots are often captured with a device pixel ratio of 2. You can therefore end up with images at 2x the resolution of the screen coordinates. The guide's general advice is relevant here: downscale screenshots to fit the API's image limits before sending them, and make sure `display_width_px` and `display_height_px` match the actual dimensions of the image you sent.